The `multiagent` block in `agents/roadtrip-planner.md` is the coordinator roster of the road trip planner quickstart (anthropics/claude-quickstarts), and it names the reviewer agent's file. If `./agents/setup.sh` returns a 400 naming `multiagent` while creating the planner, the org is not enrolled in the Claude Managed Agents update that ships coordinator rosters. Deleting the block gives a single-agent copy to use until the org is enrolled.